For a quarterly report, an operations analyst named Helga wants to separate spending increases that went through automatically from the ones someone decided on. She had been tagging rows by hand in a spreadsheet.

The Claude API records this in the `resolution` field of a spend limit increase request. When a request is approved by calling the Approve Spend Limit Increase Request endpoint, the response shows:

```json
"resolution": {"type": "decision"}
```

A request approved under the organization's auto-approval setting has the type `auto_approval` instead, along with `amount`, `currency` and `increase_amount`. Helga can sort on `resolution.type`, with one caveat: `decision` covers every resolution other than automatic approval, including an approve or deny call to the API, an admin's action in claude.ai, or an action by Anthropic. She reads `status` to tell approved from denied. `resolution` is `null` while a request is pending.